**Finding the right status page after a server error**

Which status page matters after a Claude Code server failure depends on how requests are routed. Anthropic API users look at status.claude.com. Those on Amazon Bedrock, Google Cloud's Agent Platform or Microsoft Foundry look at their provider's service status, and anyone who has set a custom `ANTHROPIC_BASE_URL` is directed to the gateway host. Claude Code supplies the matching destination itself, in the final sentence of both the 500 Internal server error message and the Repeated 529 Overloaded errors message.